**Need a sample payload for a shell command awaiting approval.** I'm building a review screen for Claude Managed Agents and want to know which fields I can display.

With `bash` under the `always_ask` permission policy, which makes each call wait for your approval, the paused call arrives on the session's event stream as an `agent.tool_use` event:

```json
{
  "type": "agent.tool_use",
  "id": "sevt_01def...",
  "name": "bash",
  "input": {
    "command": "pip install -r requirements.txt"
  },
  "evaluated_permission": "ask",
  "evaluation": {
    "type": "always_ask"
  },
  "processed_at": "2026-03-25T14:01:45Z"
}
```

`name` and `input` tell the reviewer what would run, and `processed_at` is a timestamp. `evaluated_permission` holds the outcome, while `evaluation.type` names the policy that produced it. Keep the `id`, since it becomes `tool_use_id` in your `user.tool_confirmation` reply. Managed Agents is in beta.